What tells Anthropic which organization a Claude API call from a self-hosted Claude Managed Agents server belongs to? The `User-Agent` header itself doesn't identify a deployment; it names the server software and version. The `cma-server` label in the request body doesn't either, because every server uses that identical value. Your organization is identified by the credential that the server presents on calls to the Claude API.